**How long a Claude Code runner waits on a child stuck in uninterruptible I/O**

At default settings, a self-hosted Claude Code runner (public beta for Team and Enterprise plans) holds off exiting for at least 75 seconds while the operating system delivers `SIGKILL` to a child blocked in uninterruptible I/O. That number comes from a floor: `--post-session-hook-timeout-sec` plus 15 seconds, raised by another 30 if `--push-outcome-on-release` is on. The floor overrides the nominal `30000` millisecond default of the environment-only variable that governs this wait, `SELF_HOSTED_RUNNER_SIGKILL_GRACE_MS`.